# Troubleshooting an async tools client in Python

These entries cover clients for async tools in Claude Managed Agents, a beta feature that lets you message an agent while a custom tool runs in the background.

**The SDK methods are not where you expected.** Managed Agents is in beta under the header `managed-agents-2026-04-01`. Look under `client.beta`, for example `client.beta.agents.create` and `client.beta.sessions.events.send`.

**You are unsure which ID you saved.** Read the prefix. A value starting with `agent_` identifies an agent, and one starting with `sesn_` identifies a session. The `session_id` argument needs the second kind.

**The message is sent before the stream is open.** Reverse the order: open the stream first, send the `user.message` inside the block, then iterate and branch on `event.type`.

```python
with client.beta.sessions.events.stream(session_id) as stream:
    client.beta.sessions.events.send(
        session_id,
        events=[{"type": "user.message",
                 "content": [{"type": "text", "text": "Deploy main to staging."}]}],
    )
    for event in stream:
        print(event.type)
```

**The program shows none of the agent's words.** Handle `agent.message` events. Their `content` is a sequence of blocks, so check each block's type:

```python
if event.type == "agent.message":
    for block in event.content:
        if block.type == "text":
            print(block.text)
```

**A call is still open after the tool crashed.** Your code probably raised before sending anything. A call has no closure until a result arrives for it. Wrap the tool code in `try`/`except`, and on failure send a `user.custom_tool_result` event with `"is_error": True` and text that explains what went wrong.